`claude-fable-5-2` and `claude-mythos-5-2` are the model IDs of Claude Fable 5.2 and Claude Mythos 5.2, two models with the same capabilities. A request to either ID is held to one set of rules covering thinking, effort, prefill, sampling parameters, tool choice, and structured outputs. Thinking blocks, which carry the model's reasoning, are also treated identically by both. The pair diverges in two areas only: availability, meaning who can get access, and the rate limit that each model's requests count against.